Model IDs for models earlier than Claude 4.6 change form when you migrate from Claude Models on Google Cloud (Anthropic managed) to Claude Models on Google Cloud (Google managed). The hyphen in front of the snapshot date becomes `@`, and the rest of the ID is untouched. Claude Haiku 4.5 shows the pattern:

```text
claude-haiku-4-5-20251001   Anthropic managed
claude-haiku-4-5@20251001   Google managed
```